**Is looking up current pricing optional if the claude-api skill already quotes some numbers?** *I'd like to estimate a saving offline and move on.*

It is a required step. Before sizing any Claude API saving, fetch Anthropic's Pricing page and Cost Optimization page. The per-model figures live there and change with each model release, which is why the skill's cost guide restates few of them. The measured figures it does quote can fall out of date, and wherever a fetched page differs from one of them, the page is correct. Even current published measurements are directional, so treat the estimate as provisional until it has been validated on your own project.